**Q: I've heard the cwc-makers `/maker-setup` command doesn't simply stop after flashing, and that Claude asks what I'd like to make next. Is that true?**

That's correct. Once onboarding of the Code-with-Claude Makers Cardputer is done, the third and last step of `/maker-setup` tells Claude to explain how to launch Claude Buddy, the app that setup installs, and then to ask what you want to build next. The command points to the `cardputer-buddy` skill as the reference for iterating. The cwc-makers README describes that skill as covering app iteration after onboarding (push, tail, REPL). It offers a magic 8-ball, a pixel pet and a weather ticker as ideas, and says Claude will write the MicroPython and push it to the device without re-flashing.